# Review: an `~/.ssh/config` entry for a Claude Desktop remote session

A developer proposes this entry for a host that Claude Desktop reaches with its built-in SSH client, as opposed to the device's OpenSSH client:

```
Host devbox
    StrictHostKeyChecking no
    UserKnownHostsFile /dev/null
    ForwardAgent yes
    GSSAPIDelegateCredentials yes
```

**The first two settings.** With the built-in client, a host's key goes unchecked when the entry sets `StrictHostKeyChecking no`, sets `UserKnownHostsFile` to `none` or `/dev/null`, and sets no `RevokedHostKeys`. This entry meets all three conditions. Claude Desktop then shows no password or one-time code prompt for `devbox`, so sign-in needs a key or the SSH agent.

**`ForwardAgent yes`.** The connection that carries the session ignores it. With either client, that connection keeps `ForwardAgent`, `ForwardX11`, `Tunnel`, `LocalForward`, `RemoteForward`, `DynamicForward`, `RemoteCommand` and `LocalCommand` off.

**`GSSAPIDelegateCredentials yes`.** This stays off as well, so `devbox` doesn't receive the user's Kerberos ticket over that connection. A `ProxyJump` host, available only with the OpenSSH client, is a different case: a separate `ssh` reaches it and applies its own entry.

**A version risk.** Because the built-in client connects here, the session's terminal runs its own `ssh`, as it also does whenever it can't use the session's connection. From Claude Desktop 4.16336.0, that `ssh` leaves all of these settings off. Earlier versions apply the entry's forwarding, Kerberos delegation and `LocalCommand` settings, so this entry would forward the user's SSH agent to `devbox`.

**A missing line.** The developer reports that the route is always slow. Connections time out after 30 seconds by default, so add a `ConnectTimeout` that leaves enough time. Only the OpenSSH client can give extra time to routes through a jump host or `ProxyCommand`.